**Q: I was going to swap the Linked billing code for tokens in client-side JavaScript. Does the browser do that part?**

It doesn't in this flow. The browser's job ends when it delivers the one-time code to your back end after the customer approves your app. The code exchange is a back-end step: your server sends the code to `auth.claude.com`.

The response contains two things. One is the connection ID, which identifies the connection tying the customer's Claude organization to your app. The other is the OAuth tokens. To authenticate its requests to `auth.claude.com`, your back end can use a token from your identity provider through Workload Identity Federation. Linked billing runs on Claude Platform OAuth, a Beta Service, so endpoints and parameters can change.